A training coordinator asks an engineer for three views of the company's recorded Zoom sessions: the recordings of a meeting, an "all recordings" list and an account-wide list. The endpoint titles sound alike, but their granular OAuth scopes (per-endpoint permission names) differ. The granular scopes reference in the partner-built Zoom plugin, in Anthropic's knowledge-work-plugins repository, pairs them this way.

"Get meeting recordings" uses `cloud_recording:read:list_recording_files`, and "List all recordings" uses `cloud_recording:read:list_user_recordings`. Both are also listed with `:admin` and `:master` variants.

"List an account's recordings" has no base form. It is listed only as:

```
cloud_recording:read:list_account_recordings:admin
cloud_recording:read:list_account_recordings:master
```

The engineer can therefore use unsuffixed names for the first two views if they suit the app, while the account-wide view takes one of the two suffixed names.